**Am I right that Claude for Manufacturing skills are meant to tell me how old the data is up front, and whether it came from a file?**

Yes, on both counts. The plugin's shared guidance, "Absent is not zero, and stale is not current," says: "Freshness is a headline, never a footnote." Every skill that reads an export is told to state at the start what each source's timestamp is and what window of time it covers. The reasoning is that a weeks-old export nobody noticed is the normal failure in a plant, not an exotic one. The guidance also has export-sourced data named as such. When a system that could have been read live is being read from a file, the skill is to say which one, so nobody assumes they are looking at this morning's data.